A configuration that describes Claude Platform resources today may meet different resource types or different arguments later, because these are allowed to change while the provider is in beta. You can pick the moment at which you take on such changes. The way to do it, for any project that uses the Anthropic Terraform provider, is to commit the Terraform lock file.